**Q: Claude read a huge notebook through my TypeScript Agent SDK app, and the result seems to have fewer cells than the file does. How do I detect that?**

Look for `part`. The `Read` tool returns a `FileReadOutput`, and its `"notebook"` variant has a `file` object with `filePath`, `cells` and an optional `part`. That field is set when `cells` holds only some of a notebook too large to read whole. It contains two numbers, `firstCell` and `totalCells`.

```typescript
import type { FileReadOutput } from "@anthropic-ai/claude-agent-sdk/sdk-tools";

function notebookInfo(out: FileReadOutput) {
  if (out.type === "notebook" && out.file.part) {
    console.log(out.file.cells.length, out.file.part.firstCell, out.file.part.totalCells);
  }
}
```